**Q: Hi! I'm new to Claude Code. I ran `/login`, picked "Sign in with your Console account" because it says recommended, and got "This organization doesn't allow signing in without an API key. Use an API key, or ask an admin." What did I do wrong?**

Your Claude Console organization has turned off sign-ins without an API key. The option you picked is the keyless one, and it fails once an admin disables that setting. Run `/login` again, choose the Console account, and select **Create an API key**, even though it's labeled `(legacy)`. Claude Code then creates a Console API key for you and stores it. In VS Code, choose the option that creates an API key. Your Console role must be one that can create keys.